**What happens to thinking in the turns a summary keeps?**

When application code condenses older Claude API turns, the conversation ahead of the remaining `thinking` blocks has changed, so those blocks need handling: strip them from the kept turns, or let the API discard them with `prefix_mismatch_behavior: "drop_block"`. A migration should not prescribe a compaction rewrite as mandatory; it measures the current scheme, picks `error` or `drop_block`, and writes the choice down. Keep-tail and background compaction cannot be made append-only on the client unless the on-demand compaction beta, `compact-2026-09-04`, is used.